Without a user-supplied template, the number of `.md` files in `assets/` decides how a protocol template is chosen. One file is picked with no question asked, more than one prompts the user to select from a numbered list, and zero, with no user-provided template either, produces an error and an exit. A template chosen from the folder is recorded as `"template_source": "directory"`. Claude receives these instructions from the Step 2 Clinical Protocol Foundation subskill of the clinical-trial-protocol Claude Code skill in the anthropics/healthcare repository.